# Decision guide: will a background command in Claude Code keep running?

When a dev server or long build has to survive for a while, three questions tell you whether Claude Code will leave it running.

**Who starts it?**

- *A foreground subagent* (a helper Claude spawns with its own context window): the command stops as soon as the subagent's run is over, whether through completion, failure, or interruption. This is a poor place to start a server you need afterward.
- *The main conversation or a background subagent*: the command continues past the final response. It ends when it exits, gets stopped, or hits its time limit.

**Where does the session run?**

- *Locally, in a terminal, the desktop app, or the VS Code extension*: no time limit applies to background commands.
- *Unattended, such as a `-p` run, an Agent SDK application, a CI job, or a cloud session*: background Bash and PowerShell commands are time-limited.

**Is it a non-interactive `-p` run?**

If so, the starter matters again at the end. Claude Code can wait after delivering the result for a command that the main conversation started. A background subagent's commands are stopped when the `-p` run exits, so work that must be waited on belongs in the main conversation.

One case can put a command in the background sooner than expected. In an interactive session, a background subagent's command can be moved after 3 minutes, before its timeout has elapsed. The result then includes this line:

```text
Command was moved to the background (ID: <id>) after running for 180s
```